**Letting particular colleagues into a security scan's results**

When a few named colleagues need to work with the vulnerabilities that Claude has found in your repositories, access is granted one Project at a time. A Project is the container that holds up to eight repositories in Claude Security, a beta feature for Claude Enterprise accounts. The available roles are Full, Triage, and View, and each member you add receives one of them. To assign these roles, open the Project and click Share.